A Python developer building a tutoring marketplace has a one-time code from a school's approval and searches the Anthropic SDK for a method that redeems it. No SDK covers `auth.claude.com`, so the code exchange for Linked billing (Claude Platform OAuth, beta) is a plain HTTP POST with a JSON body. The `httpx2` library comes with the Anthropic SDK. Compare `state` first, and check `iss` and `error` before posting.

```python
import os
import secrets
from pathlib import Path

import httpx2

if not secrets.compare_digest(params.get("state", "").encode(), state.encode()):
    raise ValueError("state does not match")
if params.get("iss") != "https://identity.anthropic.com/users":
    raise ValueError("iss does not match")
if "error" in params:
    raise PermissionError(params["error"])

assertion_file = Path(os.environ["CLIENT_ASSERTION_FILE"])
response = httpx2.post(
    "https://auth.claude.com/v1/oauth/token",
    json={
        "grant_type": "authorization_code",
        "code": params["code"],
        "code_verifier": code_verifier,
        "redirect_uri": "https://app.example.com/claude/billing/callback",
        "client_id": "clid_01ABcDeFgHiJkLmNoPqRsTuV",
        "client_assertion_type": "urn:ietf:params:oauth:client-assertion-type:jwt-bearer",
        "client_assertion": assertion_file.read_text().strip(),
    },
    timeout=10,
)
```

Here `params` is the callback's query, and `state` and `code_verifier` are the values stored when the approval began.